Arjun, a cloud architect at a retailer, wants Claude's model calls from company-run coding sessions to go through the Amazon account his team already uses, and he needs to know what that changes in the firewall. The sessions run in a Claude Code self-hosted environment, a public beta on Team and Enterprise plans that places runners inside his network.

When a runner sends model requests to Amazon Bedrock or Google Cloud's Agent Platform, it needs egress on port 443 to that provider's endpoints for three things: model requests, model lookups and renewing credentials. Examples are `bedrock-runtime.us-east-1.amazonaws.com` and `aiplatform.googleapis.com`. A runner that uses neither provider doesn't need these entries. Without a self-hosted Agent Proxy, `api.anthropic.com` remains a required host, since it carries the runner control plane and session streaming.